`skills/general/references/community-repos.md` is a reference file in the Zoom plugin, which lives at `partner-built/zoom-plugin` in Anthropic's knowledge-work-plugins GitHub repository. Titled "Official Zoom Sample Repositories", the file is a curated list of official repositories that Zoom hosts under github.com/zoom. Its entries are organized by product or SDK, with groups that include Meeting SDK, Video SDK, REST API and Webhooks. Each entry gives the repository link, a stars column and a short description.